**Prepended line numbers: optional, with a catch**

Prepended line numbers are the `1: `, `2: ` labels that an application can place before each line when it returns a `view` result for Claude's text editor tool (`str_replace_based_edit_tool`, Messages API), as in `1: def is_prime(n):`. They are not required, so an unnumbered result is allowed. Two parameters rely on them for successful use, however: `view_range`, with which Claude examines specific sections of a file, and `insert_line`, with which it adds content at precise locations.